A chief of staff has already built two dashboards and opened another chat channel, yet her monthly report still means copying figures out of many different apps. She wonders whether other firms hit the same wall. The venture firm Airtree did, according to Partner Jackie Vullinghs in a Q&A with Anthropic. Before Claude Cowork, Airtree's biggest operational pain point was not access to information but that the information was scattered across Google Workspace, Slack, Notion, Affinity, Sigma, Webflow, Typeform and Canva. The firm had everything it needed for board reports, portfolio updates, market research and marketing materials. Pulling the data and synthesizing insights across platforms was still slow, fragmented and inefficient. Ad-hoc dashboards, new Slack channels and consolidated reporting had not closed the gap, and Vullinghs said the time lost could have gone to deeper diligence, tailored portfolio support and getting to know founders.